**My inventory job gets `reach: null` on a few plugin versions. Can I bucket those with the harmless ones?**

Put them in an "unclassified" bucket, not with `contained`. In the Claude Enterprise Plugins API, `reach` describes how far a plugin version extends, and it can be `null` in two situations: the version was stored before components were recorded, or reach could not be determined because a skill's `SKILL.md` or a command file was unreadable.

Under today's rules, a version with such an unreadable file never gets `contained`. If it declares an MCP server or a CLI, it is `remote` despite the unreadable file. If it is not `remote`, its value is either `null` or `privileged`.